The tau2-bench airline benchmark from Sierra has 50 tasks, but the sweep in Anthropic's "Picking the Right Model" workshop does not run them all. For the sake of time it uses a difficulty-stratified subset of 20 tasks. The tasks were ranked by Haiku baseline pass rate across 3 trials.